**Q:** Does the Linked billing button need some special class like a billing variant? We don't use Claude sign-in at all, so I have nothing to copy from.

**A:** It uses `claude-button`, the same class as the sign-in button, and the same inline logo. Here is the shape of the sample for Claude Platform OAuth (beta):

```html
<a class="claude-button" href="/claude/billing/link">
  <svg xmlns="http://www.w3.org/2000/svg" viewBox="0 0 24 24" width="20" height="20" aria-hidden="true">
    <path fill="#D97757" d="..."/> <!-- logo path data shortened -->
  </svg>
  Link your Claude organization
</a>
```

Point the `href` at your back-end route that starts the approval. Since you haven't added a Claude button before, you also have to add the Claude button CSS, which this HTML needs.